**Why a standard container can be escaped, and what narrows the gap**

Code inside a standard container has no kernel of its own. Its system calls land on the same kernel that runs the host machine, so a kernel vulnerability could let that code escape the container. This holds for a container running Claude Code or an Agent SDK application. One way to reduce the risk is to catch system calls in userspace and answer most of them in a separate compatibility layer, without the real kernel taking part. gVisor is the technology that works this way.